# Decision guide: which Claude for Word feature fits the job?

Claude for Word is the Microsoft Word add-in for Pro, Max, Team, and Enterprise plans. Start from the situation in your document.

| Situation | Feature | Example prompt |
|---|---|---|
| One passage needs rewording | Edit selected text | "Rewrite this clause to make the indemnification mutual." |
| Reviewers left comments | Comment-driven editing | "Address the comment on the liability section." |
| The other side returned tracked changes | Redline summary | "Which of these redlines are dealbreakers?" |
| A template has empty sections or tables | Fill templates | "Draft the Key Risks section with four risks in the template's style." |
| A theme is scattered through the text | Semantic navigation | "Find every provision touching data retention." |

**Selection or comment?** Select text when you will state the change yourself. Claude alters only what you highlighted, preserves nearby styles, numbering, and formatting, and gives the new text the surrounding paragraph style, font, and numbering. Choose comments when the requests already sit in threads. Claude works out which text each thread is anchored to, edits that passage, and replies with a note on what it did, one thread at a time.

**Redlines.** Claude reads and summarizes a counterparty's revisions, and on request sorts them by severity or marks those worth resisting.

**Templates.** New headings, bullets, and table entries match the existing heading and paragraph styles. Tables fill in place, with no layout reflow and no change to column widths.

**Themes.** Semantic navigation returns matches by theme rather than keyword hits alone, and each result is clickable.

**Beyond the document.** Use connectors to pull in external context, and Skills to apply a reusable task recipe.